Removal comes first when a tunneled MCP server in Claude Enterprise already has a connector and its OAuth URLs should move into a setting. The Owner removes the old connector, knowing that members must reconnect afterward. Still in **Organization settings > Connectors** in claude.ai, the Owner clicks **Add** or **Add connector**, selects the custom connector option, and picks **Web** if prompted for a type. After entering the URL, name, and authentication settings, the Owner opens **Advanced** where present. With **Sign-in method** set to OAuth, the setting to turn on under **OAuth client** is **Tunnel OAuth configuration**.